`CMA_GIT__COMMIT_AUTHOR_NAME` and `CMA_GIT__COMMIT_AUTHOR_EMAIL` are the environment variables for `git.commit_author_name` and `git.commit_author_email` on a self-hosted Claude Managed Agents server. The first setting supplies the author name on an agent's commits and defaults to `Claude`. The second supplies the author email address and defaults to `noreply@anthropic.com`. They are meant to be configured as a pair, so an operator who sets one of them sets the other as well.